**Did Claude drop my conversation history? `input_tokens` looks way too low after I turned on caching.**

A low value there doesn't mean history was lost. In the Claude API, `usage.input_tokens` is not the size of the prompt. It counts only the tokens processed uncached at full price. In a healthy cached loop, that is just the tail after the last cache breakpoint, the point up to which the prompt is cached.

An agent that has worked for hours can show around 4K `input_tokens` because the rest of its prompt was served from the cache. The other tokens appear in `cache_read_input_tokens` (served from cache) and `cache_creation_input_tokens` (written to cache). Look at the sum of all three fields rather than the single one when you want to know how much the request contained.